# Code review: bootstrap keys in a Claude Desktop MDM profile

A colleague submitted these profile values to point Claude Desktop at a bootstrap server, the HTTPS endpoint that returns each user's configuration. The identity provider is Entra ID.

```text
bootstrapUrl                   = https://user:pass@config.example.com/bootstrap
bootstrapOidc.authorizationUrl = https://idp.example.com/authorize
bootstrapOidc.redirectPort     = 8765
```

**Split keys.** An MDM profile must carry `bootstrapOidc` as one JSON string. With dotted entries like these, the app silently switches to the device-code sign-in.

**No `clientId`.** This string is required. It is the OAuth client ID of the desktop app registration at the provider, which is a public client using PKCE.

**Half an endpoint pair.** `authorizationUrl` works only together with `tokenUrl`, and the pair is used when no issuer is set. Add `tokenUrl`, or replace both with `issuer`, an HTTPS issuer with OIDC discovery.

**Unneeded port.** Entra ID accepts any loopback port, so drop `redirectPort` and let the app take a free one each time. A fixed port is for providers that demand an exact match, such as Okta, where `http://127.0.0.1:<port>/callback` is registered (`http://localhost:<port>/callback` when `redirectHost` is `localhost`).

**Credentials in the URL.** Use `bootstrapHeaders` (since version 1.32885.1) in place of `user:pass@`. Its headers accompany every bootstrap config fetch, and their values are masked in diagnostics and telemetry. Without `bootstrapOidc`, the headers alone count as authentication and no per-user sign-in is required for the fetch.

The corrected OIDC value, also carrying the `scopes` that the draft lacked:

```text
bootstrapOidc = {"clientId":"<client-id>","authorizationUrl":"https://idp.example.com/authorize","tokenUrl":"https://idp.example.com/token","scopes":"<scope-1> <scope-2>"}
```